Getting a first desktop agent running with Claude's computer use tool can go two ways. A developer who wants a complete implementation built on Docker finds it on GitHub at `github.com/anthropics/claude-quickstarts/tree/main/computer-use-demo`. One who wants the loop handled by a library supplies a driver (a partner's, or their own in Python or TypeScript) and passes an approval callback, and the SDK runs both the loop and that callback. This second option is the computer toolset class for `computer_toolset_20260801`, in beta in the Python and TypeScript SDKs.